An owner opening the week might ask three growth questions: which efforts are working, what feedback customers are giving, and what competitors have changed. Claude answers them on a single page by running the growth-pulse and review-reputation skills together. In the Small Business plugin, available with a Pro, Max, Ultra, Team or Enterprise plan, the command that produces this page is /marketing-monday.